Before changing a Conditional Access policy for Claude's Microsoft 365 connector, an admin can preview the result with a clone of the policy in report-only mode. This matters for one change in particular, because it reaches every member and all their connector activity. On a sign-in frequency policy it ends the periodic reconnects, leaving each connection signed in until 90 days of inactivity expire it, so an organization that wants those reconnects should keep its policy as it is. The change in question is the exclusion of Anthropic's IP ranges in Microsoft Entra.